Ayesha owns a veterinary clinic and wants Claude's sign-in codes sent to the front desk's landline. Her fallback idea is a number she made in a calling app on her tablet.

Neither will work. Two-step verification by text message, which sends a six-digit code when someone signs in to Claude, needs a mobile number from a supported location that is able to receive text messages. Landlines and numbers created with a calling app are not accepted.

Ayesha should also think about how long she will have the number. If she can no longer get texts at it, she won't be able to sign in, and Claude's Support team can't turn off two-step verification for her. Her own mobile number, if she expects to keep it, is the suitable choice.